Structural simulations at an architecture firm can run for a long time with nothing to report. The firm's client keeps its list of running simulations in memory. Its connection to the agent sometimes closes with no error, and a restart wipes the list.

In Claude Managed Agents (beta, header `managed-agents-2026-04-01`), a session's event stream can drop, and the server can end it with no error after several minutes with no event. A client for async tools, the feature that lets the agent work while tool calls run, has to handle both cases.

Using storage that outlives the client, such as the firm's database, it should:

1. Record each call's ID before starting the call.
2. Record the call's result before sending it.

When the stream ends, the client reconnects to the session. It answers calls made while it was away and runs none twice.